Logging input tokens, output tokens and the stop reason for a raw Claude Messages API stream means reading two different events. In a basic text stream from `claude-opus-5-6`, the first event, `message_start`, reports `{"input_tokens": 25, "output_tokens": 1}` with an empty `content` array and a null `stop_reason`. The reason the reply ended, `"end_turn"` in that example, and the cumulative count `{"output_tokens": 15}` come after the content blocks, in the `message_delta` event.